A vendor hoping to pitch a product, or a team wanting to discuss one supplier's solution, will find that topic excluded from the Model Context Protocol community's forum for enterprise deployment requirements. That forum, the MCP Enterprise Interest Group, lists discussion of product-specific or vendor-specific solutions as out of scope. Only vendor-neutral discussion focused on patterns at the protocol level belongs there.